**Q: Experienced buyer here. Suppose the vendor blamed for a defect is the only one we have qualified for that part. Does the claude-for-manufacturing plugin do anything special with that?**

It does. The supplier-caused flag contract makes flagging single-source risk the third of four actions that `supplier-quote-request` takes when it receives a flag from `root-cause-capa`, after checking approval and verifying the revision. If the part has exactly one qualified supplier and that supplier is the one implicated, the contract says "that is the finding." It also says this finding is usually more urgent than the sourcing package itself.